**I've worked quality for years. When lot records are missing, my instinct is that the suspect population has to grow. Does Claude for Manufacturing follow the same logic?**

It does. The shared guidance for Anthropic's Claude for Manufacturing plugin includes the rule "Never narrow scope to make a number look better." When traceability is incomplete, for instance when no lot was recorded or no operation was stamped, the suspect scope gets wider, not narrower. The guidance also asks for an explanation: the output has to say why the scope had to widen. A reader of the result would therefore see both the larger scope and the gap in traceability that caused it.